**`event_deltas`: stripped, not rejected**

The `event_deltas` parameter on a Claude Managed Agents event stream, for example `event_deltas=["agent.message"]`, requests incremental previews of text ahead of the buffered event that holds the complete message. When the beta header in use does not carry the feature, the parameter is stripped rather than rejected. The stream still connects, and it delivers buffered events only, never a delta. The feature rides the `managed-agents-2026-04-01` beta header, and using the parameter on thread streams from the Python SDK needs `anthropic>=0.118.0`.